**My Claude Tag credential update bounced with `credential_already_exists`. Where does that leave the credential I was editing? I figured the new hosts got saved anyway.**

They weren't saved. When the Claude Tag API, in beta for Claude Enterprise organizations, refuses an update with this code, the credential that you were changing retains its previous hosts and paths.

The refusal has status `409` and means that a different credential in the same Bundle already has the `allowed_hosts` and `path_prefixes` that you asked for:

```text
another credential of the bundle has the same allowed_hosts and path_prefixes
```

Your credential therefore still covers what it covered before. To see which credential stands in the way, read the one identified by `error.details.credential_id`.